`tool_choice` is a parameter of `client.messages.create` in the Anthropic Python SDK. With `{"type": "tool", "name": ...}` it selects one specific tool by name. The unknown-keys example of the Claude Cookbook's JSON extraction recipe (April 3, 2024) passes it for `print_all_characteristics`, alongside `model`, `max_tokens=4096`, `tools` and `messages`; `MODEL_NAME` is `"claude-haiku-5-5"`.

```python
response = client.messages.create(
    model=MODEL_NAME,
    max_tokens=4096,
    tools=tools,
    tool_choice={"type": "tool", "name": "print_all_characteristics"},
    messages=[{"role": "user", "content": query}],
)
```